**Q: I've been too busy to answer Claude's questions about three uncategorized transactions. Why not just export the month-end packet so I have something to look at?**

The month-end-prep skill in Anthropic's small-business plugin tells Claude not to do that. Claude is to hold at the skill's Step 6 gate and export the close packet only after the business owner acknowledges every flag. Acknowledging means either resolving the flag ("categorize this as office supplies") or explicitly deferring it ("mark that as 'to review later'"). The skill's reason is that the close packet is the final artifact the owner files or shares with their accountant, and exporting it with open flags bakes errors into the record.